Seeing the claims of a Google identity token as readable JSON helps confirm that Workload Identity Federation with the Claude API is set up correctly. The raw token is encoded, so it has to be fetched from within the Google Cloud workload and then decoded. One shell pipeline covers both jobs, with `curl` querying the metadata server's `identity` path and a `jq` filter unpacking the payload:

```bash
curl -sS -H "Metadata-Flavor: Google" \
  "http://metadata.google.internal/computeMetadata/v1/instance/service-accounts/default/identity?audience=https://api.anthropic.com&format=full" \
 | jq -rR 'split(".")[1] | gsub("-";"+") | gsub("_";"/") | @base64d | fromjson'
```